**Q: When Claude uses the GitHub connector in Claude Desktop on 3P to actually change something, who signs off on it? Does it just go ahead?**

By default a person signs off. Tools that change something need approval for each call, or, outside Code, for each task. An administrator can alter that behavior with `toolPolicy` on the GitHub entry in `managedMcpServers`, the setting that defines how tools are approved.

Auto mode is the exception. When a task runs in Auto mode, the safety check makes the decision instead of the person.

Keep in mind that a `"*"` or wildcard `allow` in `toolPolicy` does not cover certain tools, such as `merge_pull_request` or `delete_repository`. To remove write tools entirely, set `readOnly` on the entry.